trade-study-report, a Claude for Manufacturing skill, does not run engineering analysis. Its input is scores that already exist, and they can come from three places: the variant manifest produced by the design-space-explore skill, a simulation report, or engineering judgment that is stated plainly as judgment. The skill reads those scores and turns them into a ranked, defensible comparison of the design options.